**Q: I assumed the `rect` values from `extract_form_field_info.py` in Anthropic's pdf skill were pixel positions from the top-left corner, ready to use on the page images. Is that right?**

That's mistaken. In the field info JSON that this script from the anthropics/skills repository produces, `rect` is a bounding box in PDF coordinates, ordered as [left, bottom, right, top], and y=0 is the bottom of the page. The skill has Claude render the pages as PNG images and study them to determine what each fillable field is for. At that point FORMS.md tells Claude to make sure it converts the bounding box PDF coordinates to image coordinates.